The cold-start interview of the corporate-legal plugin, published in Anthropic's anthropics/claude-for-legal repository, presents five options when it asks for the user's practice setting. They are Solo / small firm (no hierarchy), Midsize / large firm, In-house, Government / legal aid / clinic, and "My practice doesn't fit any of these." For that last choice the interview's wording is "say so. I'll adapt."